The last `text` block is where to read the JSON when a Claude API request combines JSON outputs (`output_config.format`, which sets the schema for Claude's response) with server tools such as web search. Such a response can contain more than one `text` block. An earlier one can hold text, or even JSON, that Claude wrote around a tool call, so the final block is the one to parse.